**The same agent shows up on three lines of the Risk detection page in self-hosted Claude Managed Agents. Are those duplicates?**

They're different risks. After a check finishes, the page has one row for each combination of risk and agent, so an agent with three risks gets three rows. High-risk rows are sorted to the top, which makes the first rows the place to start.

To see what's behind a row, select the risk and then select one of its sessions. That view shows the finding, the evidence for it, and a recommended fix.